Lightfield is a customer relationship management (CRM) product with a plugin listed in the Claude marketplace. The tagline on its listing reads "CRM that remembers everything and works for you." That phrase is the listing's own description of Lightfield. The plugin can be added to Claude, after which a user can access and manage their Lightfield CRM from inside a Claude conversation.